`CLAUDE_ENABLE_STREAM_WATCHDOG` controls Claude Code's stream watchdog, which aborts a request when the response headers have arrived but the body stops streaming. The watchdog is on by default for all providers, and setting the variable to `0` disables it. Its companion, `CLAUDE_STREAM_IDLE_TIMEOUT_MS`, supplies the timeout; it defaults to `300000` and is clamped to that minimum, so it can't be set lower. This Python Agent SDK example turns the watchdog off:

```python
from claude_agent_sdk import ClaudeAgentOptions

options = ClaudeAgentOptions(env={"CLAUDE_ENABLE_STREAM_WATCHDOG": "0"})
```